Token counts for a call to Claude come back with the reply, as `input_tokens` and `output_tokens` inside `usage`. The same object has `stop_reason` (such as `"end_turn"`), `stop_sequence` (such as `null`), the `model` name, an `id`, `role: "assistant"` and an array of `content` blocks. That object is the Messages API response, identified by `type: "message"`.

```json
{
  "id": "msg_018gCsTGsXkYJVqYPxTgDHBU",
  "type": "message",
  "role": "assistant",
  "content": [{"type": "text", "text": "Sure, I'd be happy to provide..."}],
  "model": "claude-opus-5-6",
  "stop_reason": "end_turn",
  "stop_sequence": null,
  "usage": {"input_tokens": 30, "output_tokens": 309}
}
```